# Mentoring dialogue: a new reviewer's first Safety Case under EFS on Amazon Bedrock

*A platform serves Claude to its end customers through Amazon Bedrock with Enterprise Frontier Safeguards (EFS), which keeps retained prompts and responses in customer-controlled storage. The platform holds the bucket in this scene.*

**Reviewer:** A file appeared under `review-cases/`. Has misuse been proven?

**Mentor:** No. Automated review found *possible* misuse, and the Case file lists the transcripts it flagged. Because we hold the bucket, we read them and investigate.

**Reviewer:** Suppose nothing is wrong. What do I send back?

**Mentor:** You save a file at `review-responses/CASE_ID.json`, substituting the Case's ID. It is due within 7 calendar days of the Case arriving:

```json
{
  "schema_version": 1,
  "case_id": "<id from the Case file>",
  "submitted_at": "2026-12-17T19:12:40Z",
  "determination": "no_violation",
  "policy_categories": [],
  "verdicts": []
}
```

**Reviewer:** I'd like to add a field for my notes.

**Mentor:** Leave it out. A response carrying anything beyond those six fields is dropped.

**Reviewer:** And if the transcripts do show misuse?

**Mentor:** Then `determination` becomes `violation`. Fill `policy_categories` by copying from the Case the categories you confirmed, four at most.

**Reviewer:** What if it is a violation but none of the Case's categories describes it?

**Mentor:** Use the category `other`.

**Reviewer:** Is there a consequence for ignoring Cases?

**Mentor:** There can be. If an end customer's Cases sit unanswered and Anthropic is unable to reach the platform, that end customer might be cut off from the models that EFS covers. To ask for access back, we would contact our Anthropic account team.